Claude for Manufacturing, Anthropic's plugin for plant work, works with four connectors once they are connected: Microsoft 365, Oracle NetSuite, Infor M3 and Autodesk Fusion. Microsoft 365 supplies documents, mail and the export folder. Only Autodesk Fusion is declared in the plugin's `.mcp.json` file. The other three are enabled in Claude's connector settings and are not declared by the plugin.